# Maintenance runbook: updating the Acme chatbot prompt when the business changes

This runbook covers `config.py` in Anthropic's Acme Insurance support chatbot (Claude API, Python, Claude Opus 5.6). Some facts appear twice in that prompt: once in a static context constant, which holds fixed company or product information, and again in `EXAMPLES`, the string of sample chats. An edit has to reach both copies.

**Opening hours change.** Edit `STATIC_GREETINGS_AND_GENERAL`, then sample 2. That sample answers "Monday to Friday, 9 AM to 5 PM EST" and ends by asking how else the assistant can help. Replace the times and keep the closing question.

**A car coverage is added or dropped.** Edit `STATIC_CAR_INSURANCE`, then sample 3, which repeats its five standard coverages as bullets, mentions the optional coverages and offers further detail.

**The product list changes.** Update the offerings in the general block first. Guardrail 1 in `ADDITIONAL_GUARDRAILS` allows information only about listed insurance types, and guardrail 2 calls for politely stating that any other type isn't provided. A product missing from the list falls under that refusal.

**The assistant's name or role changes.** Edit `IDENTITY`, the system prompt's role string. It isn't in the list below.

**After an edit to the joined parts.** The task prompt is assembled from the constants, separated by single spaces:

```python
TASK_SPECIFIC_INSTRUCTIONS = " ".join(
    [
        STATIC_GREETINGS_AND_GENERAL,
        STATIC_CAR_INSURANCE,
        STATIC_ELECTRIC_CAR_INSURANCE,
        EXAMPLES,
        ADDITIONAL_GUARDRAILS,
    ]
)
```

Print the result and read it from the top. You should meet general company information, car insurance, electric car insurance, the samples in fourth place, and the guardrails at the end.